**`subagent_type` and `subagent_retry` on `tool_progress`**

`subagent_type` and `subagent_retry` are optional fields on `tool_progress` messages in the Claude Agent SDK for TypeScript. Version 0.3.214 added them so that clients can show a subagent waiting out an API rate-limit retry. Since both are optional, a client that renders `tool_progress` messages should handle the messages that arrive without these fields.